**Existing Anthropic RBAC group membership, not in Terraform yet. What's the import ID format?**

It is a composite of two IDs separated by a slash: the RBAC Group's ID first, then the User's ID. The Anthropic Terraform provider (`anthropics/anthropic`, in public beta) supports importing a membership into the `anthropic_rbac_group_member` resource with the `terraform import` command, for example:

```shell
terraform import anthropic_rbac_group_member.example_rbac_group_member '<rbac_group_id>/<user_id>'
```

Replace `<rbac_group_id>` and `<user_id>` with the real values. They correspond to the resource's two required arguments, `rbac_group_id` and `user_id`. In this command, `anthropic_rbac_group_member.example_rbac_group_member` names the resource that receives the imported membership.